`AnthropicReadOnlyAccess`, along with `AnthropicInferenceAccess` and `AnthropicLimitedAccess`, is a managed policy for Claude Platform on AWS that contains a `Get*` wildcard over actions in the `aws-external-anthropic` AWS IAM namespace. That wildcard matches `GetMemoryStore`. Attaching any one of the three policies to a principal therefore lets it read a memory store's metadata, every memory the store holds, and the memory version history.